Which check comes first after a Claude Tag HTTP 502 depends on the wording Claude reports. Text saying no identity token was issued, or that the federated connection isn't available in this channel, means following that text or reviewing where the connection applies, with separate causes in shared channels and those with guests. With a refused sign-in or nothing after the connection name, and a connection that works elsewhere, start by confirming your rule allows the channel's agent. All are forms of `injection failed`, whose connection name is sometimes absent, as in a channel with channel-only access.